**Rank tracking in OpenSEO for Claude: which tools?**

The OpenSEO plugin, a search engine optimization (SEO) plugin in the Claude marketplace, lists three tools for rank tracking:

- `create_rank_tracker`
- `add_rank_tracking_keywords`
- `estimate_rank_tracker_cost`

Going by their names, the first sets up a tracker, the second adds keywords to track, and the third estimates what a tracker will cost. Alongside these, OpenSEO's tool list includes `create_project`, a tool whose name indicates that it creates a project.